Which custom role setting lets a non-Owner attest on the Security posture page in claude.ai and clear attestations, yet withholds the ability to turn the page off and on? The answer is **Can manage**, in the **Security posture** row of the **Admin permissions** tab, for a member whose role type is **Custom**. Expect broad reach over comments as well: this member sees all that an Owner sees and may replace or delete what colleagues saved.